Every time her travel-planning agent gets deep into a job, Mei steps in and deletes old tool output by hand so that it can keep going. She would like that pruning to happen without her.

Context editing, which Anthropic introduced on the Claude Developer Platform on September 29, 2025, does this job. When a conversation approaches its token limits, the feature automatically clears stale tool calls and their results from within the context window. It preserves the conversation flow while it does so.

Anthropic names two benefits. Agents can run longer without manual intervention, because accumulated tool results no longer fill the window. Effective model performance also increases, according to Anthropic, because Claude focuses only on relevant context. In Mei's case, the outdated tool results are the stale content that gets removed as her agent nears the limit.